# Worked example: reading one Mac's proxy logs

A user runs Claude Desktop on 3P on a Mac whose proxy comes from a PAC (proxy auto-configuration) script. The IT team reads the app's logs in order.

**In the office.** `main.log` shows `Resolved system proxy for Code sessions: http://proxy.example.com:8080`. The app gave that proxy to the agent, the Claude Code engine behind each session. The logs also show `PAC fetch from … refused: macOS requires https for this address (App Transport Security)`. macOS refused to download the sandboxed shell's copy of the script from its plain `http://` address, so task commands had no proxy. The script must be served over `https://`.

**At home, with the app still open.** The OS now answers with a direct connection, and a `Keeping system proxy` line appears. The app goes on giving new sessions the office proxy for as long as the answer for the inference endpoint is direct, SOCKS, or missing. Quitting and reopening the app clears it.

**A local Code session at home.** A line contains `handing out no proxy`. Because the answer was direct, the app checked before starting: the inference endpoint accepted a connection and the office proxy did not, so the proxy was skipped. Had a corporate launcher started the session, that check would not have run.

**Back in the office, during a proxy outage.** The PAC rule for the inference host lists a proxy and also allows `DIRECT`. The proxy accepts no connection as a local Code session starts, so the agent connects directly, even if the app window's other requests are proxied.